Whether a company is likely to see funding, an acquisition, an IPO, growth, a shutdown or headcount cuts is the kind of question that Crunchbase's predictions address. Those six events are given as examples of forecasts about a company's likely next step, and they come with an estimate of what the company is currently valued at. Users reach these predictions from AI tools and agents through Crunchbase MCP, listed in the Claude marketplace.